The `edgartools-sec-data` skill, from the Research Desk workshop in anthropics/cwc-workshops, settles what "the most recent filing" means. The agent retrieves the company's latest 10-K and its latest 10-Q with the `edgartools` package and picks whichever of the two is more recent. The skill adds that foreign private issuers file a 20-F instead of a 10-K.

```python
from edgar import Company

company = Company("NVDA")
latest_10k = company.get_filings(form="10-K").latest()
latest_10q = company.get_filings(form="10-Q").latest()
```